**Specialists and skills after the move to Claude**

Specialists and skills moved from the standalone Claude Science app arrive in Claude turned off in two cases: they were off in the app, or they had restrictions there that can't carry over. They can be switched on in Plugins or Customize, whichever your sidebar shows. Their instructions stay intact. Steps that depended on tools only the app had, such as its environment manager, may not run in Claude, and you can ask Claude for another way to carry out such a step.